**Case study: a startup's first month of fast mode limits**

A small team wanted faster code suggestions from Claude Fable 5.2 and chose fast mode, the premium-priced option that raises output tokens per second.

*Week one: the tier.* The organization was in the Evaluation usage tier, and a developer began drafting an access request. None was necessary. Claude Fable 5.2, like Claude Mythos 5.2 and Claude Opus 5.5, has a default fast mode rate limit in the Start, Build and Scale tiers. What the team needed was to leave Evaluation for one of those three, which it did.

*Week two: finding the numbers.* The limits appeared on the Claude Console's Rate limits page (platform.claude.com/spending/rate-limits). Responses reported them too. `anthropic-fast-input-tokens-limit` and `anthropic-fast-output-tokens-limit` gave the maximum fast mode tokens per minute for input and for output.

*Week three: hitting the ceiling.* A load test drained the output allowance. `anthropic-fast-output-tokens-remaining` fell, and the API answered with `429` plus a `retry-after` header stating when capacity would be available. `anthropic-fast-output-tokens-reset` showed when the output limit would reset. The input side was comfortable according to `anthropic-fast-input-tokens-remaining`, with `anthropic-fast-input-tokens-reset` giving its reset time.

*Week four: a different `429`.* The team switched all users to fast mode at once and saw errors again, this time with both `remaining` headers well above zero. Fast mode has ramp limits of its own: when fast mode usage climbs sharply, requests can get `429` even though the rate limit has not been reached.

*Discussion question.* Which headers would distinguish the week three errors from the week four errors?